Eight separate components divide the work in one web toolkit in the Claude marketplace. Choosing a tool falls to tinyfish-web, searching and reading pages to tinyfish-research, watching for changes to tinyfish-monitor, and scripted browser control to tinyfish-browser. Acting on sites belongs to tinyfish-automation, while signed-in sessions go to tinyfish-authenticated. Setup problems are handled by doctor, and reports about the product by feedback. Together, these eight are what is included in the TinyFish plugin.